**The Remote Control dropdown in the Claude desktop app**

The Remote Control dropdown in the Claude desktop app makes a computer available to threads from a Claude Code project (public beta). Set it to **Continue and start new sessions** or **Only start new sessions**, then add the folder the task needs to the **Folders** list in the app's settings. Threads can run on that computer while the app is open. The computer needs Claude Code v2.1.302 or later. If you don't see the dropdown, connect from a terminal by running `claude remote-control` in the folder.